The `vendor-ai-review` skill in Anthropic's claude-for-legal repository tells Claude to map the AI stack before reviewing terms. It lists five layers:

1. The end-user SaaS application that the organization signs up for.
2. The API gateway or orchestration layer (e.g., Azure OpenAI Service, AWS Bedrock, Google Vertex, LangChain-hosted), often invisible but always with its own terms.
3. The model provider (e.g., Anthropic, OpenAI, Google, Meta).
4. The hosted knowledge base or RAG source that Claude reads from, such as a vector database, third-party data corpus or retrieval service.
5. Additional subprocessors, meaning analytics, logging and fine-tuning partners.